**Self-Test: Picking a Judge Setup for a Claude App Eval**

A model judge is a Claude call that grades a Claude app's outputs. A pairwise judge picks the better of two outputs, and a pointwise judge scores one output against a rubric.

**1. A brand-new feature has no earlier version, and the owner wants a score for each case. Which method applies?**
Pointwise. It needs no baseline and yields an absolute number per case. Pairwise yields a win rate and fits inherently comparative questions such as a migration.

**2. Two prompts compete on tone, which is hard to define. Should each be scored alone and the scores subtracted?**
Direct comparison tends to be more accurate when criteria are fuzzy. The judge reads the input and both candidates blind, optionally with a short rubric, and ranking a pair is something model judges do more reliably than absolute placement.

**3. The eval must run on every pull request. Which judge model suits that?**
`claude-haiku-5-5`, the cheap and fast option. `claude-sonnet-5-6` is the balanced choice, while `claude-opus-5-6` is worth paying for when nuanced criteria would slip past a weaker judge.

**4. Does switching from pointwise to pairwise change that model menu?**
No. The same three choices apply to both.

**5. A story-opening generator wins most comparisons, but its openings all read alike. Did the judge malfunction?**
No. This is mode collapse, and a judge that sees one case at a time is structurally blind to it, since every output may still beat its baseline counterpart. The remedy is a programmatic or set-level diversity metric run alongside the judge.